**Q: With AI making code so cheap to generate, planning matters less, since you can just regenerate. Wouldn't a company like CodeRabbit agree?**

CodeRabbit holds the opposite view. The working thesis behind its Claude-based planning system has two parts: planning quality determines output quality, and the cheaper code generation gets, the more expensive it becomes to move in the wrong direction. On that reasoning, the AI code review company used Claude to design and build an agent orchestration system that runs a structured planning phase before any code is generated. Anthropic described the thesis and the system in its May 27, 2026 article on CodeRabbit.